Under strict tool use (`strict: true` on a Claude API tool), the `input_schema` property holds the description of the tool's arguments in standard JSON Schema format. Limitations apply, however, and only a subset of JSON Schema is supported. The example below uses `type`, `properties`, `enum`, `required` and `additionalProperties`, all of which work in a strict tool.

```json
{
  "type": "object",
  "properties": {
    "location": {"type": "string"},
    "unit": {"type": "string", "enum": ["celsius", "fahrenheit"]}
  },
  "required": ["location"],
  "additionalProperties": false
}
```